**Pin a session to version 1 of my agent via `ant`. How?**

Put the version inside the `--agent` value, which is an object, and pass the simple fields as ordinary scalar flags:

```bash
ant beta:sessions create \
  --agent '{type: agent, id: agent_011CYm1BLqPXpQRk5khsSXrs, version: 1}' \
  --environment-id env_01595EKxaaTTGwwY3kyXdtbs \
  --title "CLI docs test session"
```

Substitute your own agent and environment IDs. The `--agent` value uses the relaxed YAML-like syntax that the `ant` CLI for the Claude API accepts for structured flags: keys are unquoted, and quotes around strings are optional. Strict JSON is accepted too. Sessions are a beta resource, and commands under the `beta:` prefix send the appropriate `anthropic-beta` header automatically.